Turning effort down changes how a Claude API agent works through a task, on models that support the parameter. Effort lives in `output_config` and balances thoroughness against token efficiency. At lower values, expect fewer and more consolidated tool calls, less preamble, and terser confirmations. `medium` is often a favorable balance:

```
output_config: {effort: "medium"}
```